**No commit history in the cloud session**

Diego cloned a large repository with `git clone --filter` to speed up the download on his WSL setup. He then ran `claude --cloud` and asked Claude Code to find which past commit introduced a bug. The session had all his files but no history to search.

This follows from how the local upload treats partial clones, which are clones made with `git clone --filter`. On macOS, Linux, and WSL, Claude Code uploads a partial clone as a snapshot of its working tree without history, as long as the clone holds every tracked file locally.

A full clone is handled differently: its bundle includes repository history across all branches. Diego's partial clone is fine for tasks on the current files, and for the history question he can start from a full clone instead.